**Who connects an AWS role for Claude Tag, and where**

Letting Claude sign in to an AWS IAM role can be split between two people. Whoever runs your AWS account can do the AWS work if you give them the values from the Claude console and the trust policy. The console steps require an organization Owner or an admin who holds full Claude Tag management permission. That person opens admin settings, finds **Claude Tag** in the sidebar, and uses the **Cloud roles** section of **Federated agent access** (claude.ai/admin-settings/claude-tag/federated-cloud-access).